The **Listing details** step of a plugin submission shows how the plugin appears in Anthropic's directory, with values read from `plugin.json` and the README. To change a field before submitting, the developer edits one of those files in the GitHub repository and validates again. Once the plugin is listed, its name and short description follow the live version, so a later change requires editing `plugin.json` or the README and publishing a new version.